Write the `description` of an Agent Skill in third person, without exception. Claude receives this frontmatter field as part of its system prompt, where an inconsistent point of view can cause problems with discovering the Skill. For a Skill that works with Excel, the three possible voices compare like this:

- Good, third person: "Processes Excel files and generates reports"
- Avoid, first person: "I can help you process Excel files"
- Avoid, second person: "You can use this to process Excel files"